An IT administrator supports a law firm with offices in Chicago and Munich. Lawyers in both cities want patent search inside Claude, and he has to write setup steps that work for each group.

For DeepIP, an AI patent intelligence platform, setup has two steps. A user first adds the DeepIP MCP (Model Context Protocol) URL that matches their region as a custom connector in Claude, and then signs in with a DeepIP account. The DeepIP listing in the Claude marketplace gives two regional URLs:

```
United States: https://app.deepip.ai/mcp
Europe:        https://app.eu.deepip.ai/mcp
```

His note therefore sends the Chicago lawyers to `https://app.deepip.ai/mcp` and the Munich lawyers to `https://app.eu.deepip.ai/mcp`, and it tells both groups that the sign-in step requires a DeepIP account. The connector then gives Claude read-only search and retrieval over patent and IP-legal sources.